Planning a full set of tracked changes in markdown before touching a Word document's OOXML markup is the approach Claude is given for reviewing .docx files. The tracked changes are complete only if every one of them is implemented systematically, a point the instructions mark as critical. In the docx skill, an example from Anthropic's article "How to create Skills: Key steps, limitations, and examples", this plan-then-implement procedure for document review goes by the name redlining workflow.